**When MCP tools are the better choice**

Tools in the Model Context Protocol (MCP) suit two cases better than resources do. One is dynamic operations. The other is any situation where the AI needs to decide, based on the conversation context, whether to access certain information. Resources differ in that their data is included directly in the prompt, which fits static or semi-static content that is frequently referenced.